**What to do with finished Claude projects**

*My project list is full of completed work that I might want to look at again someday. Can I tidy it up without losing anything?*

Archive those projects. Archiving declutters your list and suits completed projects, or ones you aren't actively working on but may need to reference later. Navigate to the project, click the three dots ("..." button) in the upper right corner, and confirm that you want to archive it. Archived projects appear at the bottom of your main projects list and in the archived projects tab on the Projects page, and you can still access their conversations. An archived project can't be deleted, so you have to unarchive it first if you later want it gone.